**Q: I always assumed `--bare` had no effect on plugins. But my mod won't load and the debug log mentions it. What's going on?**

The flag is the cause. Claude Code gives this refusal reason when it was started with `--bare`:

```text
installed plugins that are not managed load no hooks module in this mode (--bare)
```

In that mode, an installed plugin that isn't managed doesn't get its hooks module loaded, so nothing your mod adds will appear. In the debug log, the message follows `hooks module`, your mod's name, and `not loaded:`. Check the command or script that launches Claude Code for the `--bare` flag, since the refusal comes from how the session was started.